**Q: I'm animating something in a Claude Code mod and calling `$.ui.invalidate('ui.render')` 60 times a second, but it's clearly not redrawing that fast. Fast clicks seem to vanish too. Why?**

Both are rate-limited. Redraws requested with `$.ui.invalidate('ui.render')` are throttled to 10 a second. In the terminal the rate is 30 a second for three places: the visible pane, the expanded band, and the hint line under the prompt. Calls that come sooner are coalesced, so your 60 calls merge into fewer redraws.

Clicks are handled differently. `ui.pointer` clicks are limited to two a second, and the app drops the rest. An interaction that depends on rapid clicking will lose input, so design for no more than two clicks a second.